Kenji is writing a validator for a game studio's tooling, and he has to decide which pointer positions to accept, in what order the numbers come, and which edges they are measured from. For the `mouse_move` action of the computer toolset in the Claude API's beta Messages API, the input type `BetaComputerMouseMoveInput` has a `coordinate` field that settles all three questions. It is an array of numbers with `minItems: 2` and `maxItems: 2`, so it holds exactly two values. They are ordered (x, y): x counts pixels from the left edge, and y counts pixels from the top edge.

```json
{"coordinate": [150, 40]}
```

This input points 150 pixels in from the left and 40 pixels down from the top. Kenji's validator rejects arrays with one number or three.